**Rejected versus deleted invites**

*New to the Claude Compliance API. If an invite to our organization never turns into a member, can I tell whether it was turned down or removed, and which invite it was?*

You can, because the two outcomes are logged under different types in `GET /v1/compliance/activities`. A rejected organization user invite appears as `org_user_invite_rejected`, and a deleted one appears as `org_user_invite_deleted`. Both point to the invite through `invite_id`, which holds the invite's tagged ID. That field is optional and nullable on each type, so handle rows that lack it. Each activity also includes an `actor` and the optional `created_at`, `organization_id` and `organization_uuid` fields.